The equity research plugin, an add-on in the open-source financial services plugin set for Cowork, writes earnings updates and initiating coverage reports. It also tracks catalysts and screens for new ideas. Like the other add-ons in the set, it builds on the financial analysis core plugin, which should be installed first for its shared tools and data connectors. A qualified professional should always review AI-generated financial analysis before anyone uses it in decision-making.